Python and TypeScript developers can undo a protection of the Claude SDK tool runner (beta), which ordinarily skips the tool calls of a turn whose output missed its schema (stop reason `schema_enforcement_failed`, on models later than Claude 5.5). One way is computing the tool result yourself without confirming a `tool_use` stop, through `generate_tool_call_response()` in Python or `generateToolResponse()` in TypeScript. Another is letting a complete call start before the turn has stopped, which `run_tools_eagerly` (TypeScript: `runToolsEagerly`) allows. Guard the first with a stop-reason check, and don't enable the second when a tool has side effects.